A platform engineer at an online furniture retailer looks after several Claude Platform workspaces, one for product descriptions, one for the shopping chatbot and one for internal tools. He wants to know which of them can be encrypted with a key that his company controls.

The feature is customer-managed encryption keys (CMEK), and two kinds of workspace qualify. A key can be attached only to a workspace with Standard data retention (30 days) or to a workspace that uses Enterprise Frontier Safeguards (EFS), which is in beta.

CMEK encrypts stored data, which explains both cases. A Standard data retention workspace retains data, and under EFS Anthropic encrypts Sealed Safety Data under the customer's key before writing it to the customer's bucket. Any of the retailer's workspaces on legacy zero data retention (Legacy ZDR) is ineligible while it stays on Legacy ZDR.